"Support is rolling out across Claude products," Anthropic wrote in its Claude changelog on July 28, 2026, describing a rollout that was in progress at the time. The support in question was for a newly live version of the Model Context Protocol (MCP) specification, namely its fifth spec release.